Helen, a retired teacher who uses Claude for family history research, followed her nephew's advice and signed out of her account on every device at once. Now her tablet and her desktop app both show a sign-in screen, and she wants to know how to get back in.

This is the expected result of logging out of all active sessions from Settings > Account on the web version of Claude. To regain access on any device, she has to authenticate again, meaning prove once more that the account is hers. There are two ways: Google login, or a login link sent to her email address. Helen can pick up the tablet, sign in with either method, and then do the same on the desktop app and any browser where she wants to use Claude.